AI Governance Benchmark, built by Goodwin, is one of the artifacts (interactive tools) that legal tech companies and law firms built in partnership with Anthropic for the Claude for Legal gallery. It benchmarks a company's approach to AI governance to surface potential gaps. Obligations Checker, built by Foley & Lardner, reviews agreements for the obligations of both parties, and helps validate expectations pre-closing and track them post-closing. On October 28, 2026, Anthropic said more artifacts were coming from Legora and Orrick.